# Choosing a quick-access spot for Claude for iOS

Three places on iOS can give you fast access to Claude for iOS: the Lock Screen, the Control Center, and the Action button. All three are available on iOS 18 and above, so confirm the iOS version before choosing. The options differ in where you start from and in how you open the app once setup is complete.

**Choose the Lock Screen if you want Claude available from that screen.** After the "Open Claude" shortcut has been added there, you open the app by tapping and holding it.

**Choose the Action button if you want to reach Claude by holding a button.** Once the Action button has been assigned the "Open Claude" control in the Settings app, holding the button opens Claude for iOS. This behavior is called Hold to Open.

**Choose the Control Center if you already swipe it open often.** Setup happens inside the Control Center itself. Swipe down from the upper right side of the screen to open it, tap and hold, tap "Add a Control," and scroll to add "Open Claude." Claude for iOS is accessible from the Control Center after that.

| Location | Where setup begins | How you reach Claude afterward |
|---|---|---|
| Lock Screen | Tap and hold the Lock Screen | Tap and hold "Open Claude" |
| Control Center | Swipe down from the upper right side | Use "Open Claude" in the Control Center |
| Action button | Settings app | Hold the Action button |